A freelance developer has been hired to pipe live meeting audio and transcripts from Zoom into a client's note-taking tool. She works with Claude and wants the low-level wire protocol written down where she can find it.

The partner-built Zoom Plugin in Anthropic's knowledge-work-plugins repository on GitHub holds that material. It is a Claude plugin for planning, building and debugging Zoom integrations, and it routes users to the right Zoom references so they need not read the whole documentation tree first. The file she wants is `partner-built/zoom-plugin/skills/rtms/references/connection.md`. It documents the WebSocket connection protocol for Zoom RTMS, which delivers audio, video, screen share, transcript and chat data to an application. The file covers the connection flow, signature generation, message types, heartbeats and reconnection. She installs the plugin's directory as a local Claude plugin.